**I'm an admin on the AWS account, yet I can't empty our Enterprise Frontier Safeguards bucket. Deleting versions under slab/ is denied. Shouldn't admin rights cover this?**

They don't, because the bucket policy from Claude Platform's Enterprise Frontier Safeguards (EFS) Terraform setup file denies that action to every principal, you included:

```hcl
{
  Sid       = "NobodyHardDeletesSlabVersions"
  Effect    = "Deny"
  Principal = "*"
  Action    = "s3:DeleteObjectVersion"
  Resource  = ["${local.bucket_arn}/slab/*", "${local.bucket_arn}/safeguards-data/slab/*"]
}
```

Here `local.bucket_arn` is the bucket's ARN. While this statement stands, no request can permanently delete a version under `slab/` or `safeguards-data/slab/`. The lifecycle rules still remove versions, expiring noncurrent ones after 3 days. To empty the bucket, the `NobodyHardDeletesSlabVersions` statement has to be removed first.